**Who tells a customer that they were unlinked**

Whenever you end a customer's Linked billing connection in Claude Platform OAuth (beta), notify them directly. If you used **Unlink** in the Claude Console, Anthropic sends them no email about it. If your back end did it, through `auth.claude.com` or through the Claude API, Anthropic emails the customer's members who hold the Admin or Billing role. Neither the sending nor the delivery of that message is guaranteed.